**Moving forward and backward through a chat's messages**

Paging through a chat's history in the Claude Compliance API means copying a value from the latest response into the next request to `GET /v1/compliance/apps/chats/{claude_chat_id}/messages` (Get chat messages). Going back one page uses `first_id`, sent as the `before_id` query parameter. Going forward uses `last_id`, sent as `after_id`. Code that reads meaning out of these values is fragile, because their format can change with no notice, so they should be passed along as opaque strings.